Messages to Claude point at a Files API file by its ID, so a Rust developer first needs to obtain that ID. It arrives as the `id` field of the file object returned once a prepared `Upload` has been sent. In the Anthropic Rust SDK, the method that sends it is `upload` on `client.files()`. The second line below passes `file.id` to a document block.

```rust
let file = client.files().upload(upload).await?;
let block = DocumentBlockParam::from_file_id(&file.id);
```